**Q: Consolidated dataset in Claude for Manufacturing: who produces it, who reads it?**

The `data-consolidate` skill produces it, and every data-dependent skill in the plugin reads it. Its shape is set by `consolidated-dataset.md`, one of the handoff contracts in `shared/contracts/`, which are files that define the data one skill emits and another consumes. The contract has a second role as well: it is the mapping target for the `custom-connector` skill. Claude for Manufacturing numbers its chains, the sequences of skills joined by these handoffs, and the contracts table lists `consolidated-dataset.md` under chains 1 and 3.